**Planning your database for Linked billing**

Three storage decisions follow from the rules of Linked billing, the beta feature of the Claude API in which a customer approves your OAuth app once and your back end then bills requests to their Claude organization.

**Put the linked profile on the customer record.** A user profile is what your requests name to identify whom they serve, and approval connects one to the customer's organization. A schema that stores a profile ID only on each person's row breaks down as soon as two colleagues from the same customer use your product, because each organization accepts a link from one profile and no more. Follow Anthropic's recommendation: create an extra profile for the organization, link that one, and keep its ID and the connection ID with the customer.

**Decide the profile type before you create the profile.** The type comes from `access_type` in the creation request. With the field absent, you get an `application` profile, and code copied from Anthropic's samples leaves it absent. If your organization resells API access, the creation request for the customer's profile must include this field:

```json
"access_type": "passthrough"
```

**Keep a ledger of customer-billed requests.** Each time you send `bill_to: "user_profile"` in `billing_policy`, which requires the `user-profiles-billing-2026-10-01` beta header, add a row to your own log at send time. You can't rebuild this record from saved responses, since none of them states who paid. The Claude Console offers totals for checking: the customer's Linked platforms page shows your app's spend this month within about a minute, and only that organization's Admin and Billing members can open it.